**The switch for the Fusion MCP server is in Fusion's own preferences, correct? I've been through plenty of API setups and just want to confirm before I go hunting.**

Correct. The Fusion MCP server, which lets Claude work in a live Autodesk Fusion session, is enabled inside Autodesk Fusion. The path is Preferences > General > API > Fusion MCP Server. Enabling it there is one of three requirements that the Autodesk Fusion listing in the Claude marketplace sets out. Fusion must also be installed and running locally, and Claude Desktop must be installed and configured with the correct port.